A school's homework-help service gets bursts of questions between classes, then goes quiet for half an hour. After each lull, the first question pays to process the long curriculum prompt again.

Claude API prompt caching offers two lifetimes, or TTLs, for a stored prompt prefix, and storing it (a cache write) costs more than ordinary input. A write costs 1.25× the base input price with the default 5-minute TTL and 2× with the 1-hour TTL.

The longer option keeps entries alive across gaps in bursty traffic like this one:

```json
"cache_control": {"type": "ephemeral", "ttl": "1h"}
```

Its higher write price means more later reads of the entry are needed before it pays off. The service should estimate how many requests will reuse the curriculum prefix across those gaps and weigh that against the 2× write.